The admin key that a meal-kit delivery startup created last year can't fetch the list of times Anthropic staff looked at the startup's Claude API content. The developer turned on the Compliance API this morning and suspects a typo in the request.

The age of the key is the cause. Those records are Access Transparency events, and reading them takes two steps in order:

1. Turn on the Compliance API.
2. Read its Activity Feed with either a Compliance Access Key or an Admin API key.

An Admin API key works only if it was created after the Compliance API was turned on. A key created earlier, like last year's, can't read the feed. The developer can create a new Admin API key now that the Compliance API is on, or use a Compliance Access Key instead.